**How do I add a credential to a vault through the Claude API, and how do I see which ones are already in there?**

In the beta Claude API for vaults, both operations use the same path and differ only by HTTP method. A `POST` request creates a credential inside the vault, and a `GET` request lists the credentials that the vault holds. The `{vault_id}` segment of the path identifies the vault you are working with.

```
POST /v1/vaults/{vault_id}/credentials
GET  /v1/vaults/{vault_id}/credentials
```

The first line is the Create a Credential endpoint, and the second is the List Credentials endpoint. Neither path includes a credential ID, since one makes a new credential and the other addresses the vault's collection of credentials.